A teammate's setup notes for a hotel review-response writer say "pick the workspace, then pick the server's account." The developer following them gets stuck on the first item, because no workspace picker is visible.

The notes have the order reversed. For a Linked billing app (beta on Claude Platform, where each hotel pays for Claude usage through its own Claude organization), both settings are on the app's **Client authentication** tab in the Claude Console, and both need the Admin role.

1. Under **Operator service account**, select the service account that will bill customers and click **Save**.
2. **Default workspace for platform auth mode OAuth tokens** now appears beneath it. This is the app's `connection_token_workspace_id` setting. Click **Choose workspace**.
3. Select a workspace that isn't archived and that the service account is a member of, then click **Save**.